**Citation fields in the asset-comps waypoint schemas**

`source_url`, `source_type` and `quote` are the fields that back findings in the waypoint schemas (the formats of the saved state files) of the asset-comps skill in Anthropic's anthropics/life-sciences repository. The `quote` is verbatim. Entries under `other_sources` add a `supports` field, which names the field that the citation backs, such as stage, next milestone, mechanism, limitations or commercial. Licensed records are handled differently: the `licensed` exception in `00-research-standards.md` is followed in place of `source_url` and `quote`.